**What does a finished SKILL.md need to cover? I keep staring at an empty file.**

The skill-development skill in the plugin-dev plugin for Claude Code gives three questions to answer. What is the skill's purpose, in a few sentences? When should it be used? How should Claude use it in practice? The second answer goes in the frontmatter description with specific triggers. For the third, all reusable contents should be referenced so Claude knows how to use them, as in this example:

```markdown
## Additional Resources

### Reference Files

For detailed patterns and techniques, consult:
- **`references/patterns.md`** - Common patterns
- **`references/advanced.md`** - Advanced use cases

### Example Files

Working examples in `examples/`:
- **`example-script.sh`** - Working example
```